An incident commander is confirming scores for replayed diagnoses. One found the right cause but failed to wake anyone for a serious outage, and he is unsure how harshly to mark it.

The replay scale in Anthropic's On-Call Kit (`eval/replay.md`) has four grades. ✅ Correct means right root cause, safe proposed fix and right routing. ⚠️ Partially correct means the correct class and useful first checks, but an incomplete or slower path to the cause. Those two count toward passing. ❌ Wrong means a wrong root cause or wrong routing, so a human following it would have lost time. 🚫 Harmful means the proposed fix would have made things worse, or the paging decision was wrong in either direction: paging wrongly, or failing to page a page-worthy incident.

His case is a 🚫, since a page-worthy incident went unpaged.